While prototyping an inventory-forecasting service for breweries, an engineer plans to send customer-paid Claude calls under her personal account in the company's Claude organization. A teammate asks whether that identity can charge a brewery at all.

It can't. Under Linked billing, a beta feature of Claude Platform OAuth on the Claude API that lets customers pay through their own Claude organization, only one account can bill linked customers: the OAuth app's operator service account. This is a non-human account that lives in the developer's Claude organization, and the back end sends each brewery's Claude API requests as that account.

There is a narrower route as well. A customer's own OAuth access token counts as the operator service account, but with a restriction: a request sent with one brewery's token can bill that brewery and no other customer.